**Q: I use the beta plugins API in the Anthropic Python SDK, and the Beta-prefixed error types for things like `scan_failed` are gone from the beta namespace. Were they deleted?**

They were renamed and moved. Version 2.21.0 of the Anthropic Python SDK (2026-12-14), which added plugins and plugin marketplaces outside beta, changed the errors and details types for six codes: `plugin_name_taken`, `registration_pending`, `scan_failed`, `scan_pending`, `skill_name_taken` and `unsupported_charset`. For beta callers, these types lost their Beta prefix and moved out of the beta namespace, so update your imports to the unprefixed names.

One thing was actually removed in that release: the target of a plugin installation setting no longer has an `organization_member` variant.